A header named `X-Client-Version` triggers Claude Code's approval requirement when an administrator delivers it through server-managed settings on a Claude for Teams or Claude for Enterprise plan. The reason is that Claude Code looks for words within header names, and this one holds both `client` and `version`. Approval is also needed for a line with an invalid HTTP header token as its name, or with a value character that HTTP headers can't carry. These checks run on the `ANTHROPIC_CUSTOM_HEADERS` variable in v2.1.251 and later.